**I manage a team that just took Introduction to Claude Tag. Is there a follow-up course aimed at someone in my role?**

Yes, take "Building Effective Human-Agent Teams". That is the course that Claude Academy's "Introduction to Claude Tag" recommends as the next resource for a team lead.

The recommendations differ by role, so you can point your colleagues elsewhere. Anyone on the team can read "Tasks to try with Claude Tag in your workspace", "Best practices for working with Claude Tag", and the use cases by channel type. The person who sets Claude Tag up for your channels is directed to resources on customizing Claude Tag for the workspace and connecting your team's tools.